Two questions about current screen sharing can be answered directly in the Zoom Video SDK for Web (`@zoom/videosdk`): which users are sharing, and which one is the active sharer. The users sharing right now come from `stream.getShareUserList()`, and the active sharer's user ID comes from `stream.getActiveShareUserId()`. The Zoom plugin's `ScreenShareManager` example wraps each in a method of the same name.

```javascript
getShareUserList() {
  return this.stream.getShareUserList();
}

getActiveShareUserId() {
  return this.stream.getActiveShareUserId();
}
```